**Retrieving what a Managed Agents session produced**

Collecting the outputs of a Claude Managed Agents session takes two steps: list the files that belong to the session, then fetch each one from `/v1/files/:id/content`. The listing call is the only place in the Files API where the Managed Agents beta header is still needed. That requirement comes from the filter the call uses, `scope_id`:

```
/v1/files?scope_id=<session_id>
anthropic-beta: managed-agents-2026-04-01
```